The sole data analyst of a professional cycling team needs far more Claude than the rest of the support staff during race season. Raising the limit for her whole group would raise it for the mechanics and coaches as well, which the team's developer wants to avoid.

For a Claude Enterprise organization, the Spend Limits API handles this with a per-user override: a spend limit attached to one member. The developer creates it with `POST /v1/organizations/spend_limits`, using an Enterprise Admin API key that has `write:spend_limits`. The override pins the analyst to that specific limit no matter what she would otherwise inherit from her group, her seat tier or the organization-wide default.

To confirm it, the developer reads `GET /v1/organizations/spend_limits/effective` and finds her row. Its `source` field, which names the level a limit was resolved from, shows `user`.